**Encryption of Google Workspace connector data**

Claude's Google Workspace connectors link a user's Gmail, Google Calendar, and Google Drive to Claude, and the data they handle is encrypted both at rest and in transit. Information that Claude retrieves through these connectors is stored on Anthropic servers and kept with the chat it belongs to, so deleting that chat deletes the retrieved data.